Of the three warnings that Ingrid set up for her freelance project, one is badly worded, one gets in the way during a debugging week, and one is obsolete. Each needs different handling.

All three are rules of the hookify plugin in anthropics/claude-plugins-official, stored as `.local.md` files in `.claude/`. The writing-hookify-rules skill covers each case.

To refine a rule, Ingrid edits its `.local.md` file, adjusts the pattern or the message, and tests immediately, since changes take effect on the next tool use.

To disable a rule temporarily, she changes one line in the frontmatter, the YAML block at the top of the file:

```yaml
enabled: false
```

The file stays in place, and setting `enabled: true` makes the rule active again. To remove a rule permanently, she deletes its `.local.md` file.